# Troubleshooting: redirects are not followed (managed MCP server, Claude Desktop on 3P)

**Symptom.** The connection test for a managed MCP server, a connector that your organization deploys to users of Claude Desktop on 3P, reports that redirects are not followed.

**Fix.** Find the address where the server finally answers, and enter it in the `url` field of the server's entry. Include any trailing slash. If `https://tickets.example.corp/mcp` redirects to `https://tickets.example.corp/mcp/`, the entry should read:

```json
{
  "name": "ticketing",
  "transport": "http",
  "url": "https://tickets.example.corp/mcp/"
}
```

**Why does the same entry work on some devices and fail on others?** Redirect handling depends on the app version. Claude Desktop 20.10192.0 or later makes one narrow allowance: it follows an HTTP 307 or 308 redirect from a managed server when the only difference is a slash at the end of the address. Versions before 20.10192.0 follow no redirect from a managed server, so even a missing slash breaks them.

**The app is up to date and the redirect still fails.** Check the status code and the target. From an `http` server, 20.10192.0 or later follows nothing beyond the slash-only 307 or 308. A redirect with a different status code isn't followed, and neither is one to another host or path.

**The redirect comes from the authorization server.** The slash allowance doesn't extend there. For metadata requests and token requests, Claude Desktop follows no redirect from the server's authorization server in any version, so updating the app doesn't help.